An on-call engineer at a media company gets an alert from a nightly job: it tried to remove a storage entry from the Claude organization, received a 400, and the entry is still there. The logged code reads `external_storage_in_use`.

This code comes from Delete External Storage, a beta Claude API endpoint (`DELETE /v1/organizations/external_storage/{external_storage_id}`), and appears in `error.details.error_code`. It means the External Storage is `active` or `draining`, so the delete didn't erase it. The error message says what to do next, which makes it the first thing to read. The `draining` case needs one more check: the delete may have started a removal that can't be undone. To see whether it did, the engineer gets the storage and reads `status.removal_started`. When that value is true, deleting the storage again later finishes the removal.